A power level such as 80%, a Type I error rate (alpha), a test statistic, null and alternative hypotheses, and the outcome measure behind the calculation all have to appear when a trial justifies its sample size. The outcome measure is almost always the primary variable. These items come from the checklist under 9.2 Sample Size Determination in FDA-Clinical-Protocol-Template.md, the template bundled with the clinical-trial-protocol skill in the anthropics/healthcare GitHub repository, where 80% is only an example value.